## The timings behind self-hosted memory sync

Memory stores on a self-hosted Claude Managed Agents environment are working copies that the SDK's `EnvironmentWorker` (Python, TypeScript or Go) keeps aligned with Anthropic. A few durations describe how that alignment proceeds.

| Duration | What it governs |
|---|---|
| 15 s | Default sync interval |
| Typically well under a minute | Delay before another running self-hosted session sees a write |
| Up to 30 s | Flush of pending uploads at session end |

**15 seconds.** Reconciliation is triggered after tool calls and happens at most once per interval. It runs both ways: changes from the remote store are written to disk, and files the agent modified are uploaded. The interval is adjustable through `memory_sync_interval` (Python, seconds), `memorySyncIntervalMs` (TypeScript, milliseconds) or `MemorySyncInterval` (Go, a duration), with a minimum of 5 s. A directory whose `.anthropic-memory-store` marker file has been removed or changed isn't synced at any interval, so leave that file untouched.

**Under a minute.** A write crosses from one self-hosted session to another only once both have synced, the writer to upload and the reader to download. Cloud sessions have no comparable wait and see each other's changes almost immediately. A design in which one agent writes a memory and another reads it moments later should allow for this gap.

**30 seconds.** When a session ends normally, the worker does a last sync, spends up to 30 s flushing uploads, and deletes the store directories. A worker cancelled partway through a session skips that last sync yet still uploads changed files and deletes the directories. A killed worker does no teardown.